Live-tailing a session in a UI, resuming it from another process and keeping its transcript through a crash all benefit from frames that reach storage before the turn ends. Version 0.1.73 of the Claude Agent SDK for Python allowed the transcript mirror to hand frames to `SessionStore.append()` in near-real-time, without holding them for the end-of-turn flush. The behavior is selected with the value `"eager"` (the alternative is `"batched"`) of `session_store_flush` on `ClaudeAgentOptions`.

```python
opts = ClaudeAgentOptions(session_store_flush="eager")  # or "batched"
```